**A customer has startup-program credits from Anthropic. Credit is credit, so that covers what we bill them, doesn't it?**

It doesn't. Credits from Anthropic's partner, VC, and startup programs aren't eligible to pay for Linked billing requests, meaning Claude API requests that your app charges to a customer's linked Claude organization (a beta feature of Claude Platform OAuth).

Some promotional credits are excluded as well, including the monthly API credits that come with Claude Max, Ultra, and Team plans. What does pay is credit bought in the Claude Console for the customer's organization, or invoiced billing if the organization has it. When nothing on the account can pay, the Claude API can refuse the request with a 402.